`gen_ai.system_instructions`, `gen_ai.input.messages`, `gen_ai.output.messages`, and `gen_ai.request.stop_sequences` are the content attributes of the `anthropic.messages.create` OpenTelemetry span for a Messages API request. They appear only on spans with Full content, from the Anthropic SDK and the Claude API alike. In order, they hold the request's `system` prompt, the request's `messages`, the response's `content` as one `assistant` message, and a string array of the request's `stop_sequences`. The first three are JSON strings that follow the OpenTelemetry `SystemInstructions`, `InputMessages`, and `OutputMessages` schemas.